Three items sit on the cost-cutting list for a plugin that generates WordPress themes: allow longer outputs, let a second model give advice, and switch to quicker generation. In Anthropic's figures for Claude Platform, none of them saves money, though two buy something else. Raising `max_tokens`, the output cap, to 64,000 did not increase cost per solved task; it solved up to 57 points more tasks on one coding benchmark and no more on another. The advisor strategy cost about 2.1 times the model alone on a coding benchmark. Fast mode bills twice the standard token prices for up to 2.5x higher output tokens per second, with no quality cost. The developer moves all three off the savings list, keeps `max_tokens` as a possible quality fix and fast mode as a speed option, and begins with prompt caching.